Someone translating the PHP, Java or Ruby Claude API quickstart into Rust can drop the output loop. Those three programs go through the response's content blocks one at a time and print the text blocks only, as this PHP version shows:

```php
foreach ($message->content as $block) {
    if ($block instanceof TextBlock) {
        echo $block->text . PHP_EOL;
    }
}
```

The Rust quickstart gets Claude's answer onto the screen with one line, because the response in the Anthropic Rust SDK offers `message.text()`:

```rust
println!("{}", message.text());
```